**My wrapper parses Claude Code's stream-json output. When startup fails I get nothing on the stream, just stderr. Any fix?**

There is one, in Claude Code v2.1.274 or later. Set `CLAUDE_CODE_STARTUP_FAILURE_RESULTS` to `1`, and a session started with `--output-format stream-json` will write a result message that names why Claude Code refused to start. This covers the startup failures that would otherwise end with stderr output alone, which is the gap your wrapper is hitting.

```bash
export CLAUDE_CODE_STARTUP_FAILURE_RESULTS=1
```

Keep launching with `--output-format stream-json`, since the variable applies to sessions started with that output format. Your parser can then read the reason from the result message.